Darnell, a privacy officer at a health insurer, is drafting a one-page handout that tells staff where patient data may go. The insurer uses Claude Enterprise with the HIPAA configuration applied, which brings Claude Code (local mode) and Cowork (local mode) under its Business Associate Agreement (BAA) with Anthropic.

Each Claude Code and Cowork feature carries one of three coverage values, and these make natural headings for the handout:

- **Covered:** the BAA applies, so members can process protected health information (PHI) with the feature.
- **Not covered:** members can use it, either right away or after an Owner enables it, but the BAA doesn't extend to it. PHI must stay out.
- **Not available:** the feature can't be used while the HIPAA configuration is applied, so coverage never comes into question.

Darnell puts only the first group on his list of places for PHI.